**Q: Odd one. My first Workload Identity Federation exchange with Anthropic succeeds, but sending the very same JWT again gets rejected, even though it hasn't expired. Why?**

Decode the JWT and look for a `jti` claim. An assertion (the identity provider's JWT that you trade for an Anthropic token) carrying `jti` is good for one exchange per issuer. When the same `jti` shows up a second time, Anthropic treats the request as a replay and rejects it, however much lifetime remains.

The federation issuer's `check_jti` field governs this check, and it is enabled by default. With it on, each exchange needs a JWT with a `jti` that hasn't been used yet. Assertions that have no `jti` claim at all aren't subject to the check.